**`find_one_by` in `anthropic_beta_memory`**

`find_one_by` is an optional nested attribute of the `anthropic_beta_memory` data source in the Anthropic Terraform provider. It has three fields, all optional: `depth`, `path_prefix` and `view`. The nested `view` accepts "basic" or "full". Its default is `basic`, which sets each memory's `content` to `null`. With `full`, a page holds at most 20 items.

```hcl
data "anthropic_beta_memory" "example" {
  memory_store_id = "memstore_..."
  find_one_by = {
    path_prefix = "/notes/"
    depth       = 1
    view        = "full"
  }
}
```